# Troubleshooting: the MCP tunnel's name was used where its domain belongs

**Applies to:** MCP tunnels on Claude Platform (research preview), deployed without programmatic access.

**Mistake.** You created a tunnel called `warehouse` in the Claude Console, then put that name, or a hostname you built from it, into the proxy's `tunnel_domain` setting and the server certificate's subject alternative name (SAN). The proxy is part of the tunnel stack that runs in your network.

**Why it is wrong.** The name and the domain have separate jobs. The name you type in the **Create tunnel** dialog box identifies the tunnel in the tunnel list, on its detail page, and in the agent MCP server picker. The domain is not something you choose. The Console assigns it automatically, in the form `abcd1234.tunnel.anthropic.com`.

**Fix.**

1. Open the tunnel's detail page and copy the tunnel domain and the tunnel ID, which begins with `tnl_`. Every deployment needs both, in either credential mode.
2. Set the proxy's `tunnel_domain` to the copied domain.
3. Issue a server certificate that has this domain in its SAN.

**Check the remaining manual inputs.** Without programmatic access, two more items are yours to provide. One is the tunnel token: click the eye icon beside **Token** on the detail page to reveal it, and handle it as a secret. The other is a CA certificate that you generate yourself and register on the tunnel.

**Still no connection?** Clicking **Create tunnel** only provisions the tunnel. A connection requires both a registered CA certificate and a stack that dials in with the tunnel token.